**Field notes: what was observed about model switches, and as of when**

Statements about switching Claude models mid-conversation with replayed `thinking` blocks (preserved thinking) come with a scope and a date. Both are worth recording in any internal write-up.

**Scope.** The observations were made on the Claude API with four models: `claude-opus-5`, `claude-opus-5-5`, `claude-fable-5` and `claude-fable-5-1`. Both modes of `prefix_mismatch_behavior` were exercised, `"error"` and `"drop_block"`. Anthropic's Preserved thinking page states the same rules and is where to read the current version.

**Status codes, as of 2026-09-03.**

| Change of model | `"error"` | `"drop_block"` |
|---|---|---|
| Upgrade | 200 | 200 |
| Downgrade | 200 | 200 |
| Round trip | 200 | 200 |
| Downgrade combined with an edit | 200 | 200 |

**Reading the table.** Identical status codes do not mean identical outcomes. Any change of model, including an upgrade from the model the conversation started on, involves the model check, which asks whether the current model reads blocks produced by another. The upgrade does not fail the request, and neither does any other row. What varies with direction is whether the earlier reasoning reaches the model:

- An upgrade of Claude Opus 5 or Claude Fable 5 blocks to Claude Fable 5.1 keeps them, feeds them to the model and counts them in input tokens.
- A downgrade of Claude Fable 5.1 blocks to Claude Opus 5 or Claude Fable 5 leaves them out of that request, unbilled.
- A round trip from Claude Fable 5.1 through an older model and back loses nothing, provided the client keeps the history intact. This was observed through four turns.

A plan for switching models should therefore account for turns that run without earlier reasoning, since failed requests were not the observed result.